Attaching a customer-managed encryption key (CMEK) to a workspace on Claude Platform or Claude Platform on AWS has one of two outcomes. If the workspace has not yet had a request, the key takes effect with the first one. If the workspace is already in use, the key can need up to a day, and data written during that wait stays under Anthropic's key. Anthropic recommends a new workspace for this reason.